# Risk register: coverage gaps in an Inference hooks deployment

Inference hooks give a Claude Enterprise organization's AI security server an allow or deny decision on governed requests. Each entry below records content or activity that the server may not see.

**R1. Attachments arrive as text.** A prompt frame, the payload sent before inference, can carry an attachment's metadata and extracted text. Raw file and image bytes are absent, and the transcript might hold just the portions of a document that Claude reads as text. *Response:* write prompt rules against text only.

**R2. Instructions outside messages.** System prompts and tool definitions are never sent. Saved preferences, project instructions, project documents and selected code come from the user but sit outside a message, and they might not be inspected. *Response:* don't build a rule that depends on reading them.

**R3. Voice mode.** Prompts and tool calls reach the endpoint, apart from a small share of tool calls. *Response:* keep another control for voice. Tell users that a denied voice call usually ends with a general error message and no deny reason.

**R4. Built-in tools skip the tool check.** Even with **Validate tool calls** on, `tool_call` events might leave out some of claude.ai's own tools. Examples are tools that read the user's past chats and saved memory, supply the local time, end the chat, switch to a larger model, search for other tools, suggest research or web search, or list, search for or suggest connectors, plugins or skills. *Response:* review these in the conversation's following `prompt` event, which includes the calls and results. If no further `prompt` event happens, that view never comes.